The List Plugin Shares endpoint, part of the Claude Platform's beta organization API, covers shares given to three kinds of recipient. According to its documentation, the owner of a member-owned Plugin can give a share to every member of the organization, to an RBAC Group (a role-based access control group), or to one member. Shares of all three kinds appear in the list returned by `GET /v1/organizations/plugins/{plugin_id}/shares`.